**Our Ruby service matches on error message strings to tell Claude API rate limits from overloads. Is there something sturdier?**

Yes. The Anthropic Ruby SDK's `Anthropic::Errors::APIStatusError` exposes a `.type` field meant for programmatic error classification. Rescue the exception and read `e.type`, which gives symbols such as `:rate_limit_error` or `:overloaded_error`:

```ruby
begin
  client.messages.create(...)
rescue Anthropic::Errors::APIStatusError => e
  case e.type
  when :rate_limit_error then puts "Rate limited"
  when :overloaded_error then puts "Overloaded"
  else puts e.type
  end
end
```

Those two symbols are examples and other types exist, which is why the code keeps an `else` branch. Compare against symbols, since strings with the same text won't match.